The operations director of a catering company learns that a software subscription's renewal notice period is shorter than her company prefers. She wants more than a warning. She needs to know what wording to ask for, what to accept if the vendor refuses, and whether the fight is worth having.

Those three needs match what the `/review-contract` skill, in the Legal plugin of Anthropic's knowledge-work-plugins repository, tells Claude to produce for a YELLOW (Negotiate) deviation, meaning a clause outside the company's standard position but within a negotiable range. Claude is told to include specific redline language (proposed replacement contract text) that brings the term back to the standard position, a fallback position if the counterparty pushes back, and the business impact of accepting the term as-is versus negotiating it. The output assists with legal work but is not legal advice, so qualified legal counsel should review it first.